**Q: Doesn't Claude act on every comment left on my pull request after I run `/ship` in Claude Code?**

Not every one. During a watch, the ongoing work on a pull request that starts after `/ship`'s review or when you type `/steward`, Claude works on your own comments plus those from a group that depends on the host:

* **GitHub**: people with write access, and Claude's bot on github.com
* **GitLab**: people with the Developer role or higher
* **Bitbucket**: default reviewers, and on Data Center, people who can push
* **Azure DevOps**: people that a branch policy names individually as required reviewers

On bitbucket.org and Azure DevOps, Claude can therefore skip teammates' comments. In a private repository on those two hosts, you can allow them.